**Reading direction and status by color**

Whether a reconciliation gap is positive or negative can be read from its color. An INFLOW or positive gap appears in `#4f8ef7` (blue), and an OUTFLOW or negative gap in `#f7614f` (red). Other hues signal status or action: `#f5a623` (amber) warns of pending items, `#3ecf8e` (green) marks a success toast, and `#9d7fea` (purple) marks auto-fill actions. This palette is the semantic accent set of the HTML dashboard made by tres-recon-gaps, in the TRES Finance plugin for Claude Code.